**`remaining` bridges a client-side rewrite of history**

`remaining` tells the server where a task budget's countdown should resume. It matters when your own code compacts the conversation between requests, which means shortening or rewriting it, for example by summarizing earlier messages. The server keeps no memory of what was spent before that rewrite. With `remaining` in `task_budget` on the next request, the countdown continues from that point; without it, the value goes back to `total`. Task budgets are advisory token allowances in beta on the Claude API (`task-budgets-2026-03-13`).